# Troubleshooting: computer use won't work in Claude Desktop

Computer use is the Claude Desktop feature that lets Claude in the Code tab operate apps on your screen. These entries cover the common setup failures.

**The Enable computer use toggle is missing or grayed out.**
Confirm the plan and platform requirements first. The feature runs on macOS (14 or later) and Windows for Pro, Max, and Ultra plans, and is in public beta for Team and Enterprise, where an Owner must turn it on in **Organization settings > Capabilities**. Then update and restart the app. An Enterprise user with a custom role needs an Owner to give that role access to computer use.

**The app stays below v18.33141.0 after updating (Team or Enterprise).**
These plans need v18.33141.0 or later. Check for updates again later. When a device policy has turned off auto-updates, request that version or a newer one from your administrator.

**The toggle is on, but nothing happens on macOS.**
Two system permissions must be granted before the toggle takes effect. Screen Recording gives Claude its view of the screen, and Accessibility gives it clicking, typing, and scrolling. Each permission that is still missing has an **Open System Settings** button next to it; click it and allow the permission.

**Clicks and typing are unreliable on macOS 27.3 or later.**
Selecting **Choose Apps** when adding Claude causes this. To redo the step:

1. Go to **System Settings > Privacy & Security > System & App Protection Override**.
2. Remove the existing Claude entry, so that you can choose its access when adding it.
3. Click **+** and add Claude.
4. Click **Override System Protections**.

Be aware that this option allows the Claude app to control your whole Mac.